Concrete changes to the Model Context Protocol (MCP) specification are driven through the appropriate Working Groups. An enterprise practitioner with a production gap to report can first have it captured as a problem statement, a use case or a recommendation, and the group that produces these is the MCP Enterprise Interest Group. Its charter places writing or owning SEPs (specification change proposals) out of scope, so it supplies requirements and leaves the specification work to others.